A security reviewer considers a contradiction: a record saying a finding cannot be exploited while also listing another route by which the exploit works. She asks whether the Claude Security plugin for Claude Code would let that through.

It would not. In `patches.json`, the fix job's working record, `confirmed: false` means the verifier named what in the pre-change code defeats the exploit. The rendering script `patch_artifacts.py` refuses the record in three cases involving that field: the value is not true or false, it is false on a unit that is not declined, or it is false beside a `still_reachable` attack path, which is the finding's exploit by another route. Her contradiction is the third case.

The script exits with code 1 and names the field. The plugin's patch specification states what follows: "A refusal is corrected and the script rerun — never worked around."